# Design note: the clause that steers a Claude Tag bug prompt

Bug prompts for Claude Tag are short Slack messages to `@Claude`, and in each of the following four, one clause shapes how the session behaves.

**A finish line.** A fix request can end with "Done means CI is green and the PR links back here." This definition of done supplies conditions that the session can check itself against.

**A branch that covers both outcomes.** For a channel where reports come in faster than the team triages them, Claude can keep a standing watch and open drafts for whatever it can reproduce:

```text
@Claude when a bug report lands in this channel, try to reproduce it. If you can, open a draft PR and tag the area owner; if you can't, reply with what you tried.
```

Because the prompt handles both "can" and "can't", no report goes without a reply.

**A named deliverable.** Some failures don't call for a pull request:

```text
@Claude why is this failing? Trace it to a cause and post what you find — diagnosis only, no fix.
```

Asking for a cause instead of a patch stops the session from jumping ahead to code changes that nobody requested, and what to do with the diagnosis remains the team's call.

**A notification filter.**

```text
@Claude watch PR #482 in acme/data-pipeline. When CI finishes, post the result here, and tag me if anything failed.
```

"Tag me if anything failed" separates results by urgency. Green runs appear in the thread without interrupting you, and only a failure does.